The student profile and current classes groups are two parts of the study profile kept by the law-student plugin in Anthropic's claude-for-legal repository, both editable through `/law-student:customize`. Student profile holds the name, school, year (1L/2L/3L/LLM), jurisdiction for the bar, and any enrolled clinics or journals. Current classes holds the class name, professor, syllabus path, exam format (closed/open book, essay/MBE/mixed) and cold-call style.